**Q: Zoom Contact Center API: how do I list, create, edit and remove skills?**

Two paths cover it, according to the endpoint inventory in the Zoom plugin of Anthropic's knowledge-work-plugins repository. The collection path handles listing and creation, and the path with `{skillId}` handles a single skill. The names in parentheses are operation IDs.

```
GET    /contact_center/skills            (listSkills)
POST   /contact_center/skills            (skillCreate)
GET    /contact_center/skills/{skillId}  (getSkill)
PATCH  /contact_center/skills/{skillId}  (skillNameUpdate)
DELETE /contact_center/skills/{skillId}  (skillDelete)
```

Both paths are relative to the base URL `https://api.zoom.us/v2`. Updating a skill uses PATCH, and its operation ID is `skillNameUpdate`, while reading one uses GET with `getSkill` and removing one uses DELETE with `skillDelete`.